A home-renovation planner starts a new agent session each time a homeowner opens the chat. By the second visit the agent no longer knows the kitchen measurements, so the developer pastes old transcripts into every first message.

Claude Managed Agents (beta) has a resource for this called a memory store. It is persistent memory, scoped to the workspace, that survives across sessions. Measurements kept in a store during one session are still there for the next session that attaches the same store.

The developer creates the store with `POST /v1/memory_stores`, then lists it in `resources[]` when creating each session, which is the only time it can be attached:

```json
{"type": "memory_store", "memory_store_id": "..."}
```

Memory store endpoints use the beta header `agent-memory-2026-07-22`, which the SDK sets for `client.beta.memory_stores.*` calls.